**Q: We've always run on a written brand guideline document. Why do brand.ai's founders think that approach falls short?**

Co-founder Michael Carter's argument is that a fixed document can't hold what a brand has become. In Anthropic's case study on brand.ai, the Claude-powered brand management platform, he said: "Today's brands exist as a massive mosaic of digital touch points, different narratives, and experiences that can't be contained in a static guideline document." Co-founder Chelsey Susin Kantor described the effect on marketing teams. She said they end up with a culture of "it's good enough" because they don't have time to do better, and that they are "trapped in a cycle of managing brand compliance instead of growing their brands."